**Briefing: how the state policy crawl decides which documents matter**

The fraud-detection skill in Anthropic's anthropics/healthcare repository runs 22 deterministic detectors, which are rule-based checks on claims. Its crawl instructions, `state-policy/CRAWL.md`, have Claude gather state Medicaid policy links selectively, narrowing the field at four points.

**Publisher.** The crawl wants the provider-manual or policy-guidelines index kept by the state Medicaid agency itself. Summary pages from CMS.gov or KFF are excluded. The prescribed web search is `<state name> Medicaid provider manual policy guidelines billing site:.gov`.

**Document type.** On the index page, Claude looks for policy and billing-guideline material. The telltale labels are "Provider Manual", "Provider Handbook", "Policy Guidelines", "Billing Guidelines", "Coverage Policy" and "Clinical Coverage", and per-specialty PDFs are also sought.

**Specialty.** Some indexes are hubs that merely link out to a sub-page for each specialty. In that case Claude follows the 2–3 sub-pages most relevant to the detectors and captures the PDF links there. The named candidates are Transportation/NEMT (non-emergency medical transportation), Personal Care/HCBS (home and community-based services), Physician, Pharmacy and DME (durable medical equipment). The instructions warn against crawling exhaustively and set roughly 10–20 documents per state as the target.

**Detector tag.** Every document kept is listed in the state's `<state>.json` config with a `detector` field. That field holds the ID, or several IDs, of the detectors the document would inform, drawn from D4, D15, D16, D19, D20, D23 and D3.